**"The tunnel client never connects" and its neighbors**

"The tunnel client never connects" is the troubleshooting case for a Claude Enterprise MCP tunnel whose `tunnel-client` log keeps lacking `relay authenticated`, the message showing that Anthropic accepted the connect token. Don't jump to it from an empty search in the first seconds; run the search a second time first. A different outcome has a different fix: when `relay authenticated` lines exist but omit one of your route names, add that route. On a research preview tunnel, this guidance holds for release 3.0.0 or later.